Four hosted MCP servers share the host hcls.mcp.claude.com and differ only by path. The address https://hcls.mcp.claude.com/clinical_trials/mcp is Clinical Trials, https://hcls.mcp.claude.com/npi_registry/mcp is NPI Registry, https://hcls.mcp.claude.com/icd10_codes/mcp is ICD10 Codes, and https://hcls.mcp.claude.com/cms_coverage/mcp is CMS Coverage. A fifth server uses its own host: https://pubmed.mcp.claude.com/mcp is PubMed. These five are the hosted servers connected to the Claude for Healthcare plugin from the anthropics/healthcare repository.